**Which control covers which audience**

Developers who use the Claude Code command line get their plugin policy from Claude Code managed settings. For members working in claude.ai and Cowork on a Team or Enterprise plan, the matching control is Organization settings > Plugins & skills. Rolling a single plugin out to both audiences means choosing one of these two controls or combining them.